**Q: After accepting the EFS terms, an admin can apparently disable Anthropic Human Review. Is there a permanent consequence?**

Yes. Accepting the terms for Enterprise Frontier Safeguards (EFS, in beta) enables an Organization Admin to turn off Anthropic Human Review. On Claude Platform and on Claude Models on Google Cloud (Anthropic managed), doing so for a workspace turns on Access Transparency for that workspace. Access Transparency records Anthropic personnel access to the data it covers, and once it is on, it can't be turned off. The change applies one workspace at a time. On those two platforms, turning on EFS or attaching a customer-managed key triggers Access Transparency in the same way.